A pub quiz has moved online, and the quizmaster, Declan, would like typing switched off while a question is on screen, then opened to the whole room between rounds. His developer wonders who is able to flip that switch.

In the Zoom Video SDK for Web, only the host can change chat privileges, meaning the setting that decides who may send messages to whom. The host's chat client calls `setPrivilege` with one of three `ChatPrivilege` values from `@zoom/videosdk`, as the Zoom plugin for Claude shows:

```javascript
await chatClient.setPrivilege(ChatPrivilege.All);           // Allow all chat
await chatClient.setPrivilege(ChatPrivilege.NoOne);         // Disable chat
await chatClient.setPrivilege(ChatPrivilege.EveryonePublicly); // Public only
```

Declan therefore has to be the session host. His question button uses `NoOne` to disable chat, his between-rounds button uses `EveryonePublicly` for public messages only, and `All` allows every kind of chat again.